To protect small machines, a municipal permit office plans to let each server handle just 12 agent turns at a time. A developer worries that busy parent agents will take every slot and leave their helper agents unable to run.

On self-hosted Claude Managed Agents with `store.backend: postgres`, the knob is `scheduler.max_concurrent_turns` (`CMA_SCHEDULER__MAX_CONCURRENT_TURNS`), the most turns that one server runs at once. It defaults to `128` and can go as low as `1`.

The server keeps additional slots that only subagent turns can use: a quarter of the setting, and never fewer than `4`. A value of `12` therefore gives 12 turns plus 4 subagent turns, since a quarter would be only 3. The default gives 128 plus 32. Agents in dynamic workflow runs have their own separate limit, equal in size to the setting, which the office should include when it estimates load.